Claude Code was adopted rapidly by Zapier's engineering teams, who use it for everything from code generation to automated merge requests. Anthropic's Claude Enterprise case study describes a system built by Zapier's CTO: when someone adds an emoji to a Slack thread, Claude analyzes the context, generates code and creates a merge request for the team to review, all within minutes.